A project coordinator is drafting a schedule for replacing an old warehouse system. He needs the order of the stages and wants to know where the team can pause.

The Code Modernization plugin for Claude Code lays out its path as numbered steps:

| Step | Command |
| --- | --- |
| 0 | `modernize` |
| 1 | `modernize-preflight` |
| 2 | `modernize-assess` |
| 3 | `modernize-map` |
| 4 | `modernize-extract-rules` |
| 4b | `modernize-review` |
| 5 | `modernize-brief` |
| 6 | `uplift`, `transform` or `reimagine` |
| 7 | `modernize-verify` |
| 8 | `modernize-harden` |

Step 5 is the plan to approve, step 6 is the build, step 7 is the proof, and step 8 is a security scan of the legacy system. Each step stands alone, so the coordinator can place a review after any of them.